# Troubleshooting scheduled tasks after Claude Desktop's automatic copy

These entries apply to Claude Desktop on third-party (3P) after it automatically copied data stored on the computer under an earlier third-party configuration.

**A task that used to run is now off.** Copied tasks normally keep their on or off state. If you had already made a scheduled task under the new configuration, earlier tasks in the same tab (Claude or Code) can arrive turned off. Turn on the ones you still need. Another cause applies when the copy ran before 5.11492.0 and is still on: version 5.11492.0 or later brings the projects and scheduled tasks of a Claude Desktop export imported with **Import as my own**, and those tasks arrive off.

**The task shows Default model.** Every copied task arrives this way. Set the model again.

**A run is waiting for you.** Tasks that ran on **Auto** or in bypass permissions mode arrive on **Auto** when the app offers that mode. Other tasks arrive with no permission mode, and a run waits at each approval until you set one. If the copy ran on a version before 5.11492.0, every task waits for your approvals until you set its mode again.

**A task appears twice.** This can follow a copy made before 5.11492.0. Delete the scheduled task you don't need.

**A task still runs after you removed the copy.** Removal leaves copied scheduled tasks in place. A task in the Claude tab whose project was removed keeps running without the project's description and memory, and its page offers an **Unlink** button.